A hobbyist named Tobias wrote a small Windows program that joins a video session and then pauses until a flag says the join is done. It hangs forever. His code matches the first common mistake in the Zoom plugin for Claude's Windows guide to the Zoom Video SDK:

```cpp
sdk->joinSession(context);

while (!g_joined) {
    Sleep(100);  // No message processing!
}
```

The SDK reports events by posting messages to the thread's queue, and this loop only sleeps. No Windows message is processed, so no callback fires, including the `onSessionJoin()` that would set `g_joined`. Processing messages while waiting fixes it:

```cpp
while (!g_joined) {
    MSG msg;
    while (PeekMessage(&msg, NULL, 0, 0, PM_REMOVE)) {
        TranslateMessage(&msg);
        DispatchMessage(&msg);
    }
    Sleep(10);
}
```

Now the join message is dispatched, the callback sets the flag, and the wait ends.